**Kill, relaunch, confirm**

An application that runs shell commands for Claude sometimes has to throw its shell away: end the process, start another, then tell Claude in a `tool_result` block that this was done. The new shell inherits none of the old one's working directory, environment variables or running processes. The trigger for this sequence in the Claude API is a `tool_use` block with the input below, which is the restart request of the bash tool (`bash_20250124`):

```json
{"restart": true}
```